To find a given record in Anthropic's `litigation-legal` plugin (claude-for-legal repository), start from what it describes. The house practice profile lives in `CLAUDE.md`. The portfolio ledger, one entry per matter, is `matters/_log.yaml`. Everything specific to a single matter sits in `matters/[matter-slug]/`: intake, theory and posture go in `matter.md`, the append-only event log is `history.md`, the on-demand advocacy-facing timeline is `chronology.md`, and hold notices for issue, refresh and release are saved as `legal-hold-v[N].docx`.